**Moving from stub handlers to a real browser**

Placeholder handlers for Claude's browser use tool (`browser_toolset_20260801`) can return bare strings such as `typed: install`, and a string is valid as a result's `content`. So is a list of content blocks. Once real automation replaces the stubs, one addition is due: calls that navigate or manage tabs also report the tab state, for instance a tab's `tab_id`, `title`, `url` and `active` flag. That report is a content block of type `browser_state`.